**Writing validation for our Inference hooks verdicts. What are the field limits, and how strict is Anthropic about them?**

In the verdict that an AI security server returns for a Claude Enterprise organization, `deny_reason` may run to 500 characters. `reference_id` may run to 50, drawn from `[A-Za-z0-9._:/-]`. Each is a string or null.

Going outside those limits costs you part of the field or the whole field, but never the deny. A 700-character reason is truncated, and an ID containing `#` is malformed and gets dropped silently; `action` is honored both times. That leniency doesn't extend to `action` itself, where any value besides `"allow"` or `"deny"` is a webhook failure rather than a verdict.